**Decision guide: does the Brightcove plugin fit your setup?**

The Brightcove plugin in the Claude marketplace is offered for managing videos, players, live streams, analytics and more on Brightcove from Claude. Brightcove, in the listing's description, is a leading platform for hosting, managing and delivering video. The plugin works through the Brightcove MCP server, which links Claude to a Brightcove account. Four questions help settle whether it suits a team.

**Does your client qualify?** The MCP client, meaning the application that connects to the server, must support remote servers with OAuth. Sign-in to Brightcove uses OAuth 2.0.

**Is your account ready?** Having a Brightcove account is only part of the requirement. The MCP server must also be enabled on that account.

**Do your permissions cover the work?** Each action taken through the server runs under the permissions of the user's Brightcove account. A person planning to manage delivery rules from Claude, for example, acts with whatever permissions their account holds.

**Is your task within scope?** For control over playback and delivery, the server manages playback authorization, playback rights and delivery rules. Teams that run Cloud Playout channels can manage them from Claude, and the same is true of SSAI ad configurations. Gallery, Interactivity, Audience and Social are also among the parts of Brightcove that the server works with.

A team with a qualifying client, an enabled account, suitable permissions and a task in these areas meets the conditions that the listing sets out.